Reaching Claude Models on Google Cloud (Anthropic managed) from the `ant` CLI takes two values, a project and a workspace ID. The OAuth sign-in `ant auth login` plays no part on this platform, and another credential may take precedence over the Google Cloud configuration. Pass the values with `--google-cloud-project` and `--google-cloud-workspace-id`, or set them as `ANTHROPIC_GOOGLE_CLOUD_PROJECT` and `ANTHROPIC_GOOGLE_CLOUD_WORKSPACE_ID`.

```sh
ant --google-cloud-project "your-project" --google-cloud-workspace-id "your-workspace-id" models list
```